**Q: Checking my understanding before I build: an app can't kick off Zoom's AI Companion features until the meeting is actually running, and it needs host rights to start them. Correct?**

Yes on both counts, and there is a third condition. The Zoom plugin's AI Companion example for the Zoom Meeting SDK for Windows (in Anthropic's knowledge-work-plugins repository) lists three prerequisites. First, the feature must be enabled in Zoom account settings. Second, host privileges are needed for starting features. Third, the meeting must be in progress, meaning its status is `MEETING_STATUS_INMEETING`. These requirements apply to the AI Companion features as a group, which covers Smart Summary (AI-generated meeting summaries) and AI Query (questions and answers about meeting content).